**Q: Does Anthropic need our consent to use our company's API traffic for training Claude, or is it something we have to opt out of?**

Anthropic needs your explicit permission. Without it, Anthropic does not train Claude models on your organization's enterprise data.

Keep training separate from retention when you think about this. Whether Anthropic stores your prompts and responses depends on the workspace setup. In a workspace on Enterprise Frontier Safeguards (EFS, in beta), Anthropic doesn't retain Messages API prompts and responses, while a workspace on Anthropic-managed storage has encrypted copies stored by Anthropic. Training Claude on enterprise data is a different matter, and it requires explicit permission.